Chidi manages a team of embedded engineers who run Claude Code on remote build machines over SSH and inside WSL. He set a Code retention period in Claude Desktop on 3P, yet the remote sessions never clear.

SSH and WSL sessions are skipped unless he turns on `codeSessionRetentionIncludeSshAndWsl`, a boolean labelled "Delete idle SSH and WSL Code sessions" and available since version 18.19841.0. It requires `codeSessionRetentionDays` to be set. With both in place, SSH and WSL Code sessions idle for that period plus 7 days are deleted permanently, so a 30-day period means 37 idle days.

Sessions already expired go at once. Files on the host and in WSL remain, transcripts included, but where the host holds no transcript the conversation is gone. The key may also end idle Claude Code on SSH hosts.